**Worked example: a first pull request to the Anthropic Terraform provider**

Priya wants to fix a bug in the Anthropic Terraform provider and has never contributed to anthropics/terraform-provider-anthropic before. She follows the process in the repository's CONTRIBUTING.md.

She begins by forking the repository and creating a branch from main. In her checkout she runs the setup scripts, which install the required dependencies and leave a provider binary in the root directory:

```sh
$ scripts/bootstrap
$ scripts/build-provider
```

Next she writes the fix. The project uses gofmt, the standard code formatter, as its code style, so she formats her work with the repository's script:

```sh
$ scripts/format
```

She adds a test for the fix. Her change alters user-facing behavior, so she also updates the documentation; the same step would apply if she had changed a public API. She runs the test suite, confirms that every test passes, and opens a pull request that clearly describes what changed and why she changed it.

Since this is her first pull request, the CLA bot leaves a comment asking her to sign Anthropic's Contributor License Agreement (CLA). Priya signs by replying to that comment. Her contribution could not be accepted without this step, and she will not have to repeat it, because the requirement is one-time for each contributor.

The pull request now waits for review. At least one maintainer has to review it before it can be merged, a rule that covers all pull requests to the repository.